Model output, system prompt text, and the new user messages, tool results and system reminders that accompany each request can all appear on Claude Code's OpenTelemetry spans. The whole system prompt can also be exported, in the `claude_code.system_prompt` event. This content appears when two conditions hold together: detailed beta tracing is active, and prompt logging is enabled with `OTEL_LOG_USER_PROMPTS=1`.